When a draft prompt edit for a Claude-powered app contains names or wording lifted from the eval cases that failed, it has likely memorized those cases. Such an edit tends to raise the score on the train split, the cases studied during iteration, while leaving held-out cases where they were. The draft should be rewritten so that it states what the app did wrong in general terms. In eval hill-climbing, the loop of changing an app and re-scoring it, this steer is called "generalize, don't memorize."